Two user profiles are required for a platform's customer who serves Claude to their own customers, and the platform records which is which. The first is set up through the Enterprise Frontier Safeguards (EFS) onboarding steps for internal use only, and its requests go through a workspace with EFS on. The second carries requests from the customer's own customers through the workspace without EFS. Those downstream customers are treated together as one customer without EFS.